The draft skill of the legal-clinic plugin, in Anthropic's claude-for-legal repository, lists a common template set by practice area. For immigration, the set covers six documents: the I-589 asylum application narrative, client declaration, motion to change venue, motion to continue, FOIA request and country conditions summary. For housing, it covers four: the eviction answer, a demand letter (repairs/deposit), a motion to stay execution and discovery requests. Claude is told to match a student's request against the clinic's template set.